Marta changed a single script in a custom skill, the folder of files that teaches Claude her firm's way of reading financial statements. She began writing her own loop to open files and assemble an upload, unsure whether to send only the script she touched.

The Anthropic Python SDK has a helper that replaces the loop. `files_from_dir`, imported from `anthropic.lib`, takes the path of a skill directory and produces the value for the `files` parameter of `client.skills.versions.create`, the method that adds a version to an existing skill. The Claude Cookbook custom skills notebook gives it the directory path rather than the one modified file:

```python
from anthropic.lib import files_from_dir

skill_path = str(SKILLS_DIR / "analyzing-financial-statements")
version = client.skills.versions.create(
    skill_id=financial_skill_id,
    files=files_from_dir(skill_path),
)
```

`SKILLS_DIR` is the folder holding her skills. In SDK 2.x, `client.skills` is generally available without a beta header.